**We locked our federation rule down by keeping only the `anthropic_federation_rule_workspace` resources we want. `applies_to_all_workspaces` is still `true`. That's enough, right?**

No, the rule is still enabled in every workspace. While that argument is `true`, the Anthropic Terraform provider's rule ignores what `workspace_ids` holds. Creating or destroying those resources only edits the list, and so does enabling or disabling the rule in a workspace outside Terraform.

To restrict the rule, set both of these on it in the same apply:

```hcl
applies_to_all_workspaces = false
workspace_id              = "wrkspc_00000000000000000000000"
```

From then on, the rule is enabled only in the workspaces on its `workspace_ids` list. Read that list, since it can hold more workspaces than the one you set.